# Questions and answers: updating a Claude Enterprise MCP tunnel that is deployed from rendered manifests

**We deploy our MCP tunnel with `kubectl apply`. What do we edit?**
Edit `values.yaml`. The manifest, `rendered.yaml`, is output that you produce from the chart and those values.

**How do we produce the manifest?**
Work in the directory that holds `values.yaml`, and use the chart version and digest that you verified:

```bash
helm template mcp-tunnel \
  oci://us-docker.pkg.dev/anthropic-public-registry/charts/tunnel:<chart-version>@<chart-digest> \
  -n mcp-tunnel \
  -f values.yaml > rendered.yaml
```

**Does Kustomize change the procedure?**
Only the deploy step differs. Either run `kubectl apply -f rendered.yaml` or deploy the rendered output with Kustomize.

**Some tasks list steps for Helm only. Which steps do we follow?**
Follow the Helm steps. That rule covers `kubectl apply`, Kustomize, and Argo CD wherever the tool has no instructions of its own.

**Our install isn't called `mcp-tunnel`. Do the commands still work?**
They do once you adapt them. `mcp-tunnel` is the name that the commands assume, and an install with another install name uses its own name in that place in each step and command.

**How do we follow the rollout after applying?**
Run `kubectl -n mcp-tunnel rollout status deployment/mcp-tunnel`. After it, list the gateway pods with `kubectl -n mcp-tunnel get pods -l app.kubernetes.io/component=gateway`.

**Is this also how we adopt a new release?**
It is the later part of that job. A new release goes through the upgrade procedure first, which verifies and prepares it, and these steps follow.